An alert labeled "request not run" wakes the on-call engineer at a hiking-trail app, whose route descriptions Claude writes in large background jobs. Sometimes a colleague stopped the job on purpose, and sometimes the job ran out of time. The alert can't tell these apart.

The Message Batches API, which handles bulk Messages requests asynchronously, already records the difference in each request's result type. A result of `canceled` means the user canceled the batch before that request could be sent to the model. With `expired`, the batch reached its 24-hour expiration first. The two share everything else that matters here: the request never went to the model, and it isn't billed.

So the alert can branch on the type. It can stay silent for `canceled`, which a person chose, and notify the team about `expired`, which nobody asked for.